Before a city library launches its "ask about our catalog" helper, the director puts a question to the developer: how was this model tested for safety, and what did its maker decide when releasing it? The developer has only a spreadsheet of tricky prompts he tried himself against Claude Haiku 4.5, plus a few blog posts by strangers.

Anthropic's own account is the system card, a document covering the safety evaluations and deployment decisions for a model. The one for Claude Haiku 4.5 is at https://www.anthropic.com/claude-haiku-4-5-system-card.

It matches both halves of the director's question: the evaluations address the testing, and the deployment decisions address the release. The developer can send that link along with his spreadsheet. This card concerns Claude Haiku 4.5 specifically, a legacy model released October 15, 2025, and not Claude Haiku 5.5, the current Haiku model.